**Incident review: an agent-creation call that returned after one attempt (Anthropic Go SDK)**

*What happened.* A Go provisioning job called `client.Beta.Agents.New()`, received a 5xx server error carrying the header `x-should-retry: true`, and got that error back with no second attempt. The on-call engineer suspected a bug, because `client.Messages.New()` retries 5xx errors by default.

*Finding.* The Anthropic Go SDK worked as designed. Some create methods, including `client.Beta.Agents.New()`, are retried only after a 429 Too Many Requests response or when the SDK fails to connect and the request never leaves the machine. The API has processed nothing in either situation, so repeating the call cannot produce a duplicate resource. Every other error goes straight to the caller, whatever `x-should-retry` says. A server error can follow a successful creation, and so can a connection that drops or times out once the request is on its way.

*Action 1.* The job now checks whether the agent exists before it calls the create method again.

*Related finding.* The job's Messages calls had no overall deadline. The SDK's defaults apply to each attempt separately: a non-streaming Messages attempt times out after 10 minutes, and the default HTTP client waits up to 10 minutes for response headers on any Claude API request. Neither one bounds a stream's total length.

*Action 2.* Messages calls now receive a context with a timeout, which spans all retries and keeps counting down across them, plus `option.WithRequestTimeout()`, which limits each retry:

```go
ctx, cancel := context.WithTimeout(context.Background(), 5*time.Minute)
defer cancel()
message, err := client.Messages.New(ctx, anthropic.MessageNewParams{
	MaxTokens: 1024,
	Messages: []anthropic.MessageParam{
		anthropic.NewUserMessage(anthropic.NewTextBlock("Summarize the setup.")),
	},
	Model: anthropic.ModelClaudeOpus5_6,
}, option.WithRequestTimeout(20*time.Second))
```